**Expiry of `requestState` for Claude uploads**

`requestState` is the string with which a remote MCP server matches Claude's second upload call to the upload request it issued. Under the experimental File Uploads and Downloads extension (`io.modelcontextprotocol/files`), it should expire after about an hour. When the server returns several upload targets, about two hours is the right span. Each upload target has to stop working before `requestState` expires.